Fast mode, 300K batch output and the `computer_20251124` computer use tool are all absent from Claude Opus 5.6 and Claude Sonnet 5.6 on Claude Platform. The first carries a qualifier: there is no fast mode unless the docs list it. The third has no platform exception, so `computer_20251124` is unavailable for these two models even on Amazon Bedrock.